**Besides attributes, what timestamped markers come on Office agents spans?**

Those are span events, which capture lifecycle transitions and counter-equivalent signals in the traces Office agents send to a custom OpenTelemetry collector (for Claude Enterprise and direct-provider deployments). They include:

- `agent.query` (one user turn): `exception`, and `file_upload` with `file_id`, `mime_type` and `content_category`
- `agent.stream` (one API call to Claude): `first_token`, `stream_complete`, `stream_error`
- `agent.compaction` (one auto-summarization): `compaction_start`, `compaction_complete`, `compaction_error`
- `file.upload` (one uploaded file): `exception`

The `exception`, `stream_error` and `compaction_error` events each carry `exception.type`. File upload requires a Claude.ai sign-in and isn't available on Amazon Bedrock, Google Vertex AI, or gateway deployments. The `agent.tool_execution` span has its own tool events as well.